Data Engineering is a plugin listed in the Claude plugin marketplace, at claude.com/marketplace/plugins/data-engineering. Its listing describes it as a comprehensive data engineering plugin and names three areas of work it covers: exploring a data warehouse, authoring pipelines, and managing Apache Airflow. All three are brought directly into the user's coding workflow.